Toggling risk detection off and back on won't help when a check never finishes after a crash on a self-hosted Claude Managed Agents server. The check that was running at the time of the crash prevents new ones until it clears, which happens 20 hours after its start. A check that began at 9:00 AM, for example, clears at 5:00 AM the next day. In the meantime, you might find `waits for an open run` in the server log.